**I wrote one function for the 15-day wait in our Compliance API Security posture check, always counting from `attested_at`. Any problem with that?**

Yes, row 11 uses a different start. The 15 days are how long you wait for a late Activity Feed activity before storing and flagging a placeholder, the stand-in for what your SIEM store lacks. Counting from `attested_at` is correct for row 10, where the response shows an attestation that has no matching stored activity. Row 11 is the case where `status` is `failed`, `current_value` is `null`, and your store lacks an attestation as Failed (`control_failed`). There, the 15 days count from the first run that shows the `status`. On your first run for an organization, both rows store the placeholder at once with no review.